A knowledge management lawyer is responsible for making the firm's documents look and sound alike. The drafts coming from a new AI plugin use unfamiliar terms and a layout the partners dislike. Anthropic's Claude for Legal plugins offer him two ways to fix this.

The first is to supply material. He drops the firm's terminology, house style and branded templates into the plugin's `CLAUDE.md` and its `references/` folder, and the skills pick them up.

The second is to fork a skill, meaning to make his own edited version of it. Every skill is a markdown file under `skills/`, so he can open it and change the steps it follows, the gates it applies and the format of its output. If the partners want results laid out differently, the output format in that file is the part to edit.